**I'm new to Claude and mostly use it on my phone. Do I need a computer to stop my chats from being used for training?**

Your phone is enough. On a consumer account such as Claude Free, Pro or Max, the model improvement setting can be changed on a mobile device:

1. Select your name from the settings menu.
2. Select Settings.
3. Select Privacy.
4. Find "Help Improve Claude" and click the button under it to toggle it off or on.

When it's off, Anthropic leaves your new and stored chats out of future model training. Training already started and models already trained still include your data, and conversations flagged by safety classifiers may still be used for trust and safety purposes.